**I unshared my Claude chat but Google still lists it. Can I hurry this along?**

I already set the chat to Private, so the public link is dead, yet the result is still on Google. I also found the text on some other website. Anything else I can do?

Yes, and the two problems need separate steps. With sharing turned off for the Claude chat, you can use Google's Remove outdated content tool to speed up its removal from Google's results, which otherwise waits on Google's recrawl schedule. For the copy that a third-party site saved, you need to contact that site directly. Turning off a public link (Free, Pro, Max, and Ultra plans) disables it on claude.ai but can't delete copies already made elsewhere.